**How to restart a Claude agent in a fresh context window**

When a long task clears Claude's context window, you can either compact the context or begin with a brand new window. Consider the second option. Claude's latest models (the current generation covers Claude 4.6 and later models and Claude Haiku 4.5) are extremely effective at discovering state from the local filesystem, and in some cases that ability is worth using in place of compaction.

1. **Leave state on disk.** Have Claude record structured information, such as test results or task status, in JSON or another structured format, which makes the schema requirements explicit to it. General progress and context can go in freeform notes.

2. **Track the work in git.** The git log shows what has been done, and git supplies checkpoints that can be restored. The latest Claude models do especially well at following state across multiple sessions this way.

3. **Prescribe the opening moves.** Tell Claude exactly how to begin the new window. Here `progress.txt` holds the freeform notes and `tests.json` holds the test statuses:

```text
Call pwd; you can only read and write files in this directory.
Review progress.txt, tests.json, and the git logs.
Manually run through a fundamental integration test before moving on to implementing new features.
```

The first line fixes the working directory and its limits. The second points Claude at the three records of earlier work. The third has it exercise the existing system before it adds anything new.